A veterinary clinic's scheduling assistant stays open on the front-desk computer all day. After a quiet stretch of about ten minutes, the app's live connection to the self-hosted Claude Managed Agents server drops, and the developer first suspects the clinic's network.

The server itself is closing the connection. A client follows a session through an event stream, and `limits.event_stream_idle_timeout` sets how long that stream can go without an event before the server closes it. The environment variable is `CMA_LIMITS__EVENT_STREAM_IDLE_TIMEOUT`, and the default is `10m`, which matches the symptom.

For longer quiet periods, the developer can put a larger duration, such as `30m`, in the server's YAML settings file and restart the server. The value must be greater than zero, so `0` can't be used to turn the timeout off.